`anthropic_beta_memory_store` and `anthropic_beta_memory` manage Managed Agents memory stores and memories in the Anthropic Terraform provider, which is in beta. Each has an Amazon Bedrock counterpart, and so does the agent type:

| Object | Managed Agents | Managed Agents on Amazon Bedrock |
| --- | --- | --- |
| Memory store | `anthropic_beta_memory_store` | `anthropic_beta_bedrock_memory_store` |
| Memory | `anthropic_beta_memory` | `anthropic_beta_bedrock_memory` |
| Agent | `anthropic_beta_agent` | `anthropic_beta_bedrock_agent` |

A provider block set to `platform = "bedrock"` should be used only with the Amazon Bedrock types.